Precise edges for an entry area on a scanned PDF form are read from a cropped, zoomed piece of the page image. The start is the exact pixel following the label at which the entry area opens. The end comes before the next field or the edge. The remaining measurements are the top and the bottom of the entry line or box. Claude is given this checklist in the zoom refinement step of Approach B in FORMS.md, the pdf skill's form-filling guide in anthropics/skills.